**Release notes compared with a live review: Anthropic's case for its October 2026 webinar**

Anthropic's page for the webinar "Claude Rearview Roadmap Review: October 2026" draws a contrast between reading release notes and attending a live review of what Claude has shipped. The page starts from the pace of change: it says that Claude ships every month across four places, namely chat, Cowork, Claude Code and the Claude Platform.

*The need.* According to the page, a rollout plan depends on knowing two things, what has changed and what matters the most.

*The limit of release notes.* Anthropic's claim is that "release notes can’t tell you which changes matter for your org."

*What the webinar was to offer.* In the session, listed for Oct 22, 2026, from 2:00 to 2:45 PM PT, the Anthropic product team was to go back over what had shipped and say what each change meant for an organization's admins and users.

*The live elements.* Two parts of the announced format depended on the session being live. The first was a full demo of one launch, showing how it works end to end. The second was open Q&A, which was allotted 15 minutes.